**The fallback branch that grants too much**

During code review, Amara notices a `switch` in a colleague's TypeScript Agent SDK app that sorts MCP servers by origin. It lists a few known values, and its `default` branch assumes that anything else is the app's own server.

That fallback is backwards. The value being switched on is `source` from `McpServerProvenance` (Agent SDK v0.3.274 or later), which says where a server's definition came from. It is `sdk`, `plugin`, or a configuration scope: `user`, `project`, `local`, `dynamic`, `managed`, `enterprise`, `claudeai` or `agent`. The field is typed as `string` and the set is open, so values outside this list can appear. An unrecognized value must be treated as a configured source, never as `sdk`, which marks an in-process server the application registered.

```typescript
function origin(server: McpServerProvenance) {
  if (server.source === "sdk") return "own";
  if (server.source === "plugin") return "plugin";
  return "configured"; // known scopes and unrecognized values
}
```